A startup founder has two search tools running separately over her product documentation. One understands loosely phrased questions, and the other finds exact error codes. Her testers open both and compare the answers by hand.

The next step, according to the Claude Academy course "Claude with Amazon Bedrock", is to merge their results. In a RAG (retrieval-augmented generation) pipeline, semantic search uses embeddings to find conceptually related content, and BM25 lexical search finds exact keyword matches. Merging the two gives the pipeline the semantic understanding of embeddings together with the precision of keyword matching, which creates more robust search.

This hybrid approach has a simple shape. Each user question runs through semantic search and BM25 in parallel, and the results are then combined for better overall relevance, replacing the testers' manual comparison.